An IT technician, Marguerite, has been asked to prepare a laptop and a spare phone so that a colleague can let an AI agent operate the handset. She wants a checklist before she begins installing anything.

For Android-MCP, the open-source MCP server that bridges AI agents and Android devices, the Claude marketplace listing gives three minimum requirements. The first is Python 3.13 or higher. The second is Android Debug Bridge (ADB), one of the two ways the server interacts with UI elements, alongside the Android Accessibility API. The third is UV, a fast Python package manager. The listing attaches a condition to ADB: it must be installed, and the device must be connected and authorized. Marguerite therefore checks the Python version, installs ADB and UV, and confirms that the spare phone is both connected and authorized.